**How to control which members an organization-owned Plugin is for (Claude API)**

An installation setting states which members an organization-owned Plugin is for. The Claude API lets an organization manage these settings on a single Plugin or as a default for a whole plugin marketplace, which is where Plugins live.

1. **Find the marketplace.** `GET /v1/organizations/plugin_marketplaces` lists marketplaces newest first. The results include members' personal marketplaces as well as the organization's own. To read one by ID, call `GET /v1/organizations/plugin_marketplaces/{marketplace_id}`.

2. **Set a default.** For one of the organization's own marketplaces, call Update Plugin Marketplace:

   ```
   POST /v1/organizations/plugin_marketplaces/{marketplace_id}
   ```

   Each Plugin in that marketplace that lacks its own setting takes this default as its organization-wide setting. Plugins added afterward are covered too.

3. **Review a Plugin's settings.** List Plugin Installation Settings returns them with the most recently created first:

   ```
   GET /v1/organizations/plugins/{plugin_id}/installation_settings
   ```

4. **Set or change one.** Set Plugin Installation Setting applies to the whole organization or to one RBAC Group, a group of users in the Claude Enterprise tenant:

   ```
   POST /v1/organizations/plugins/{plugin_id}/installation_settings/{target}
   ```

5. **Remove one.** The same path with `DELETE` removes the Plugin's own setting, again for the whole organization or for one RBAC Group:

   ```
   DELETE /v1/organizations/plugins/{plugin_id}/installation_settings/{target}
   ```